The address api.actvox.com is the host named in the Claude marketplace listing of a plugin that reads and updates shared ActVox workspaces, with their pages, tables, comments, files and assigned tasks. The component that connects to that host is a connector bundled with the plugin. Both the connector and the plugin that includes it are called ActVox.